**Q: We just got Claude Code's OpenTelemetry metrics flowing into our monitoring backend, and I have a blank alerts page staring at me. What do people usually alert on?**

Three alerts are common starting points:

* **Cost spikes.** Claude Code reports cost in the `claude_code.cost.usage` metric. Its values are approximations, not official billing data.
* **Unusual token consumption.** Token counts are reported in `claude_code.token.usage`.
* **High session volume from specific users.** Claude Code emits `claude_code.session.count` when a session starts.

Every Claude Code metric can be segmented by the standard attributes, so an alert can be scoped to part of your organization instead of firing on one overall total.